A real estate tool generates listing blurbs with the Claude API. It sends a request, shows a spinner, and displays the blurb only once the complete response has come back. Its developer has read that time to first output (TTFT) is the number to lower and wants to optimize for it.

TTFT measures how long until the first text or tool call appears, after any thinking. In an application that doesn't stream Claude's responses, that timing means little, because the realtor never sees the early text; the spinner stays until the end. The metric becomes meaningful once the tool starts streaming. The developer can still choose TTFT, but should know what it can't show today. For a user who wants the finished result, the wait that usually matters is the whole task's time.